A ski resort's operator wants a lift-pass agent to call a protected MCP server with its own OAuth token. She emails the two teams involved. The login team replies that its port is clean, while the MCP server's owner isn't sure what else listens on theirs.

She is setting up workload authorization grants (beta) on self-hosted Claude Managed Agents, which the server's operator does once for each MCP server. The first step belongs to other people: the owners of the authorization server and the MCP server configure their servers to accept grants. Before she allows any host, both owners must confirm that no port needed for grants has a service that trusts requests from her network. One uncertain answer means the standard steps don't cover her case, so she stops. The documentation in her release's archive describes other ways to protect that service.